**Comparison: two connectors for the `/architecture` skill**

Anthropic's Engineering plugin includes the `/architecture` skill, which writes Architecture Decision Records (ADRs), documents that capture a design decision. The plugin's commands work standalone, and they can also use MCP connectors to a team's tools. The skill refers to these tools by placeholder names that begin with two tildes, and it gives Claude extra instructions for two of them. Each set of instructions applies only if that connector is connected.

| Connector placeholder | Instructions to Claude when it is connected |
|---|---|
| `~~knowledge base` | Search for prior ADRs and design docs; find relevant technical context |
| `~~project tracker` | Link to related epics and tickets; create implementation tasks |

The two differ in direction. Both knowledge base instructions concern finding material that already exists. The project tracker instructions include creating something new, namely implementation tasks.

That difference lines up with the two ends of the skill's ADR template, whose six sections run in this order: Context, Decision, Options Considered, Trade-off Analysis, Consequences and Action Items. Context, at the top, covers the situation and the forces at play, which is the subject matter of earlier ADRs and design docs. Action Items, at the bottom, is a numbered checklist of implementation steps and follow-ups, which is the subject matter of tracker tasks.

Between those ends, Decision states the change being proposed, and Trade-off Analysis sets out the key trade-offs between options with clear reasoning. Consequences, the fifth section, answers three questions about the decision: what becomes easier, what becomes harder, and what the team will need to revisit.